**Q: Does the judge in the Claude Cookbook RAG evaluation give partial credit?**

No. The verdict is true or false, and a partly right answer can come out false. In the end-to-end evaluation of the retrieval augmented generation (RAG) guide published July 2, 2024, Claude 3.5 Sonnet served as the judge. It marked an answer incorrect when the answer omitted a critical item or substituted a different one.

One case involved required fields. The generated answer listed "type" and "text", while the reference required "index" and "delta", with type and text nested inside "delta". The judge acknowledged that the answer recognized the need for text content and a type, yet rejected it for missing "index" and misunderstanding the nesting.